**Agent ignores its reference file, apparently**

*Our Claude agent is supposed to read a style guide file during each eval case. Scores look as if it never did. My manager thinks we've hit the model's limit. Have we?*

Nobody can tell yet. A result that makes the file look useless is also what you would see if the file never reached the agent. `/claude-api hillclimb` withholds trust from any score that depends on a mechanism, whether a file the agent should read, a tool it should call or a memory store it writes to, until a one-off probe shows that mechanism taking effect end-to-end. Run that probe before round 1. If it fails, you have a wiring fault to repair. Check the wiring first, and only then consider the conclusion that the model can't do the task.